**Choosing a primary key for a per-user activity table**

*Emails are readable and `user_id` looks like noise. Why wouldn't I key my SIEM lookup for Claude Compliance API activities on email?*

Because emails change and `actor.user_id` doesn't. It is a stable, opaque identifier for the user account that stays the same when the person's email or display name is updated. It is also consistent across every Compliance API endpoint and activity payload, and it joins against your identity provider's stable user identifier. Make it the primary join key.

`actor.email_address` still has a role: matching against directory email when a stable ID is unavailable. Both fields are present when `actor.type` is `user_actor`, so check that value before reading either one.